**Self-test: async executors in the Anthropic Java SDK**

Four exercises on the threads behind asynchronous Claude API calls, each followed by its answer.

**1. A developer chains `thenApply` onto a call's `CompletableFuture` while the request is in flight. What runs the callback?**
The client's completion executor does. That executor starts async requests, processes their responses and runs callbacks chained before completion. Had the future already been complete, the callback would run on the thread adding it. With `thenApplyAsync`, or another `Async`-suffixed method, the completion executor is not used.

**2. Seventy such callbacks each block on a slow database query. What happens with default settings?**
The default completion executor has at most 64 threads. Once all 64 are occupied, further work executes on whichever thread submits it, which can block the thread that made the call or one of the HTTP client's threads.

**3. What is the fix on Java 21? On Java 17?**
Supply your own executor through `completionExecutor`, a builder method available in the latest version of the Java SDK.

```java
AnthropicClientAsync client = AnthropicOkHttpClientAsync.builder()
    .fromEnv()
    .completionExecutor(Executors.newVirtualThreadPerTaskExecutor())
    .build();
```

Virtual threads need Java 21 or later, so on Java 17 pass `Executors.newCachedThreadPool()`.

**4. Can one small fixed-size pool serve as both `completionExecutor` and `streamHandlerExecutor`?**
It should not. The `streamHandlerExecutor` runs handlers for async streams, and each stream keeps one of its threads until the stream ends. In a shared bounded executor, a few streams could occupy every thread and delay all other async calls.